**Safety classifiers on Claude Fable 5.1**

Claude Fable 5.1 runs safety classifiers that can block a request, in which case the Claude API response has `stop_reason: "refusal"`. These classifiers generate fewer false positives, meaning benign requests blocked by mistake, than those of Claude Fable 5 did at its launch. Looking for vulnerabilities in source code is a permitted use. The false positive rate is not zero, however, so a harmless coding request can still be refused.